# State and Presentation in the email-agent Demo

The `anthropics/claude-agent-sdk-demos` repository contains an email-agent demo, and that demo includes a design document titled the UI State and Components Specification. It describes a TypeScript and React system for keeping persistent UI state and showing custom components inside the email agent. Its central idea is a division of labor: data is managed in one place and drawn in another. Actions and listeners change the data, and components display it.

Two terms carry the design.

**UI State** is structured data that persists and stands for application state. Expenses, packages and tasks are typical examples.

**Components** are React components that present UI state in the chat interface. Each one is written as a TypeScript/React file and runs on the frontend. A component names the UI state it relies on, describes how that state should look, and may contain interactive elements that trigger actions.

A database sits between the two sides, and traffic through it has a direction. On the read side are the UI components, which take state from the database in order to render it. On the write side are three kinds of code: actions, listeners, and component lifecycle code. The word "component" therefore shows up on both sides, as a reader when it renders and as a writer through its lifecycle code.

Two transports connect the parts. Stored state is reached through HTTP endpoints. Changes travel over WebSocket, which broadcasts each update to every connected client, and a component re-renders automatically when the state it depends on changes. If a listener records a new package, each connected client that shows a component for that state redraws it.